Whether Terraform state ends up with a skill file's full text or just its hash depends on one argument. Text typed directly into the configuration is saved to state in plain text, and that is what the `content` argument does:

```hcl
file {
  path    = "my-skill/notes.md"
  content = "Summarize each report in three sentences."
}
```

A file that is referenced by its path on disk leaves only a hash in state. In the beta Anthropic Terraform provider, that option is `source`, set in a `file` block of an `anthropic_skill` resource in place of `content`.